**Opting in to pausable turns takes a header and a body field**

If you want a cut-off Claude response to be continued instead of regenerated, the request has to opt in at two places. One is the `anthropic-beta` header, with the value `resumption-2026-10-08`. The other is this field in the body:

```json
"resumption": {"type": "enabled"}
```

Leave the token out when the turn begins. After a pause, the follow-up call carries the token it received:

```json
"resumption": {"type": "enabled", "token": "Er0BCkYIBxgC..."}
```

These settings enable Resumable Messages, which is in beta on the Claude API.